**Signed out of an MCP server on another computer**

Finding yourself signed out of an MCP server on a second machine can trace back to signing out of Claude Code on the first. Since Claude Code 2.1.347 (December 14, 2026) made sign-out request revocation of recently used MCP logins where possible, some servers end your sign-in elsewhere too. When a login cannot be revoked, a warning lists it by name. The commands involved are `claude auth logout` and `/logout`.